**The `auth` block of an `anthropicGoogleCloud` upstream**

On a Claude apps gateway upstream with `provider: anthropicGoogleCloud`, which targets Claude Models on Google Cloud (Anthropic managed) and needs Claude Code v2.1.307 or later, `auth` takes Google credentials and not an API key. An empty block, `auth: {}`, uses Application Default Credentials. The alternative is `service_account_json`, set to the path of a service account key file.

```yaml
upstreams:
  - provider: anthropicGoogleCloud
    project_id: example-prod
    workspace_id: wrkspc_01ABCDEFGHIJKLMN
    auth: {}
    # OR the path to a service account key file:
    # auth: { service_account_json: /secrets/sa.json }
```